At home on her Pro plan, Hana had Claude moving data from Excel into PowerPoint without touching any settings. At the architecture studio where she works, which is on a Team plan, the same request goes nowhere.

The defaults differ by plan. In the Claude add-ins for Microsoft 365, cross-app mode (Claude reading from one app and changing another) depends on a toggle named "Let Claude work across files". It is on by default for Pro and Max plans and off by default for Team and Enterprise plans. Hana should open Settings in each add-in, meaning Claude for Excel, PowerPoint, Word, and Outlook, and turn it on. The toggle is per-device, so her home setup doesn't carry over to the studio computer, and she has to enable it in every host she wants to coordinate from. A direct Claude account sign-in is also required.